An existing Claude Haiku 4.5 chat can still be continued on the Free, Pro, or Max plan. After October 29, 2026, the date Haiku 4.5 was removed from the model selector on those plans, Claude answers new messages in that chat using Claude Haiku 5.5. The user is free to switch to a different model at any time.